A team behind a spreadsheet-formula helper swaps its model from Opus 4.6 to Opus 4.7, and every call starts failing with a 400. Nothing else in their TypeScript code changed, and it still caps Claude's reasoning at a fixed token count through `budget_tokens`.

That parameter is the cause. In the Claude API, the `budget_tokens` thinking budget is removed on Fable / Mythos 5/5.1/5.2, Opus 4.7+, and Sonnet 5+, and sending it to those models returns a 400. On Opus 4.6 and Sonnet 4.6 it is deprecated rather than removed, which explains why the problem surfaced only after the upgrade.

The fix is to replace the budget with adaptive thinking, the recommended mode for all of these models:

```typescript
thinking: { type: "adaptive" },
```

Code that still targets Opus 4.6 or Sonnet 4.6 should make the same change, given the deprecation.